Seeing the numbers 466–499 and 735 in a cost sheet for Claude desktop automation tells you which tool generation it describes. The range is system prompt overhead in tokens, and about 735 is the input token cost of each tool definition, taken from a measurement with `computer_20250124`. Both apply only to the earlier, beta computer use versions, `computer_20251124` and `computer_20250124`. They should not be reused for the `computer_toolset_20260801` toolset.